Windows Terminal is the first choice of Claude Code's `claude-cli://` deep link handler on Windows, followed by PowerShell and then `cmd.exe`. This order is fixed. To have deep links, the URLs that open Claude Code in a new terminal window, start in Windows Terminal instead of a PowerShell or `cmd.exe` window, install Windows Terminal on the machine.